Clients will start calling an institutional salesperson soon after a company reports, and he needs a few lines telling him whether the quarter was good and why.

Page 1 of the earnings update template in the earnings-analysis skill, from Anthropic's anthropics/financial-services repository, has a quick summary box for this. It labels the quarter BEAT, INLINE or MISS. It then shows revenue and adjusted earnings per share (EPS) as reported, as estimated, and as a variance in both dollars and percent. Three key takeaways follow, each one sentence long and marked with ■. The figures below are placeholders:

```
Q[X] [YEAR] RESULTS: [BEAT / INLINE / MISS]

                Reported    Est      Variance
Revenue         $X,XXX      $X,XXX   +$XXX (+X%)
EPS (Adj)       $X.XX       $X.XX    +$X.XX (+X%)

Key Takeaways:
■ [Takeaway 1 - one sentence]
■ [Takeaway 2 - one sentence]
■ [Takeaway 3 - one sentence]
```